`=?base64?SGVsbG8=?=` is the example of a valid Base64-wrapped header value in the conformance tests of SEP-2243, the Model Context Protocol (MCP) proposal "HTTP Header Standardization for Streamable HTTP Transport" (created 2026-02-04, now Final). The wrapper is the prefix `=?base64?` and the suffix `?=`, with Base64 text between them. A server receiving this value decodes it to `"Hello"` and then validates the result.

```
=?base64?SGVsbG8=?=   ->   "Hello"
```

SEP-2243 is a historical record, so the current MCP specification governs implementations.